`agent.version()` and `updatedAgent.version()` play different roles when the Java SDK updates a Claude Managed Agents agent through its beta namespace. The first is input: it is read from the object obtained earlier and placed in the update params. The second is output: it is read from the object that `update` returns and gives the new version created by the change.

```java
var updatedAgent = client.beta().agents().update(agent.id(), AgentUpdateParams.builder()
    .version(agent.version())
    .system("You are a helpful coding agent. Always write tests.")
    .build());
System.out.println("New version: " + updatedAgent.version());
```